Kwame, a contractor updating a research agent for a client, has three AWS values exported in his shell: an access key ID, a secret access key and a session token. He found room for the first two in curl's `--user` option and cannot see where the third belongs.

In a Managed Agents Update Agent request on Claude Platform on AWS, the session token travels in a header of its own, `x-amz-security-token`. It sits next to the AWS Signature Version 4 signing options:

```bash
--aws-sigv4 "aws:amz:$AWS_REGION:aws-external-anthropic" \
--user "$AWS_ACCESS_KEY_ID:$AWS_SECRET_ACCESS_KEY" \
-H "x-amz-security-token: $AWS_SESSION_TOKEN"
```

Kwame leaves `--user` holding only the key ID and secret, and adds the header line to his curl call to `/v1/agents/$AGENT_ID`. The request also includes the beta header `anthropic-beta: managed-agents-2026-04-01`.